**`ant --version` as a pre-check for `ant apply`**

`ant --version` reports which release of Anthropic's `ant` CLI is installed. The check matters before using `ant apply`, the command that syncs Managed Agents resource files from a repo to the Claude API. That command needs `ant` 2.18.0 or later. With anything older, the CLI can refuse to apply some agent and deployment files.

```sh
ant --version   # expect 2.18.0 or newer
```